**`baseline/traces/case_17_rep0.json` against `v2/traces/case_17_rep0.json`**

`baseline/traces/case_17_rep0.json` and `v2/traces/case_17_rep0.json` hold the same eval case and the same rep (repetition 0) from two points in a `/claude-api hillclimb` loop on a Claude-powered app. The analyzer, which reads transcripts between rounds, diffs such a pair to see exactly what behavior changed. Each file is a JSON list of turns shaped `{role, content, thinking?, name?}`, with `thinking` and `name` optional. A turn's `role` is `system`, `user`, `assistant`, `tool_call` or `tool_result`.